A software firm sells tools to public agencies, and its counsel, Anil, is looking at a document checker meant for border officers and a research aid meant for courts. He asks whether such government uses land on Europe's high-risk list.

Three of the Annex III areas summarized by the `/ai-inventory` skill in the ai-governance-legal plugin (anthropics/claude-for-legal) address public-sector work under the EU AI Act. Law enforcement covers risk assessment, polygraphs, deepfake detection, reliability of evidence and profiling. Migration, asylum and border control covers risk assessment, travel document verification and examination of applications. Administration of justice and democratic processes covers research and interpretation, and influencing elections.

The skill marks the whole summary `[verify against current AI Act text — Annex III]`, so Anil confirms each match against the current Act. A match gives the tier `high_risk`, with area and subsection noted.